**Hard-deleted a chat through the Compliance API. Can I fetch it again?**

*Ran the delete before saving a copy.*

No. A chat that has been hard-deleted is not retrievable through the Compliance API. A hard delete happens in two ways: someone deletes the chat through the Compliance API itself, or the Claude Enterprise organization's retention window expires.

Until then, the organization's retention policy sets the limit: chat, file and project content is retained for as long as that policy allows. Pull any messages you want to keep before calling a delete endpoint, and before the retention window ends. A user deleting a chat in claude.ai is a different case, since that chat stays listed with `deleted_at` populated, although its messages come back without content.